# How to add the second install when switching an MCP tunnel's certificate option

This procedure applies to MCP tunnels in Claude Enterprise on Helm or Docker Compose. A new certificate option is adopted by adding a second install that uses it. Do not start while a certificate authority (CA) replacement is unfinished; bring that to completion first.

1. **Make room.** Tunnel clients are pods and hosts, and one can be refused if all installs together exceed three. If you have two added hosts, remove one. On Helm, size the second install's `gateway.replicaCount` to fit, which means `1` next to a single default install with its two clients. With three already running, reduce one install's count and apply the change before going on.
2. **Pick a name and a directory.** The second install needs another install name, and that name goes into every step and command for it. Use a new directory so that you don't overwrite the first install's files.
3. **Test for early removal.** This step applies only when three things are all true. The second install needs a CA the tunnel doesn't have yet, another install uses the tunnel's second CA, and no install other than added hosts shares the first install's CA. In that case, remove the first install's added hosts and then the first install, under its own name and directory. Otherwise, move on.
4. **Run the setup.** Follow the Helm setup or the Docker Compose setup from beginning to end, as another install of an existing tunnel. Use the new certificate option and any replica count from step 1.